`run` is the field of a `betaZodTool` definition that holds the tool's code. It receives the input described by the Zod `inputSchema` and can return a string as the result. `betaZodTool`, a beta helper of the Anthropic TypeScript SDK for the Claude Messages API, also takes a `name` and a `description`.

```typescript
import { betaZodTool } from "@anthropic-ai/sdk/helpers/beta/zod";
import { z } from "zod";

const weatherTool = betaZodTool({
  name: "get_weather",
  inputSchema: z.object({ location: z.string() }),
  description: "Get the current weather in a given location",
  run: (input) => `The weather in ${input.location} is foggy and 60°F`
});
```

The finished object goes to `anthropic.beta.messages.toolRunner()` as `tools: [weatherTool]`.